How long the translation fan-out will take is estimated from the manifest size and the pilot's per-file timings, given both as wall-clock minutes and as active-attention minutes, at the end of the stress-test report. The step's own cost is recorded as a single tab-separated row with columns `step`, `timestamp`, `wall_clock_min`, `tokens`, `subagents` and `model`, for example:

```
3	2026-06-11T14:02Z	21	2035336	35	claude-sonnet-4-6
```

Unavailable values are written as `unknown`, and `key=` prefixes are not allowed. The Claude Code Migration Kit's `prompts/03-stress-test.md` appends this row to `migration/cost-log.tsv`.